The `networking` field of a Claude Managed Agents (beta) cloud environment controls the sandbox's outbound network access and has two modes. In `limited` mode, the sandbox is restricted to the hosts in `allowed_hosts`, and setting `allow_package_managers` or `allow_mcp_servers` to `true` allows additional access. In `unrestricted` mode, the sandbox has full outbound access except for a general safety blocklist. Use `limited` unless the agent must reach sites you cannot list in advance.